A developer keeps 45 of Claude Code's Edit tool proposals and turns down 5, so 90 percent were accepted. The arithmetic puts the accepted count over the sum of accepted and rejected counts, written `accepted / (accepted + rejected)`. The result is the tool acceptance rate. It is computed per tool type from the counts that the Claude Code Analytics API reports under `edit_tool`, `multi_edit_tool`, `write_tool` and `notebook_edit_tool`.